Prompt caching increases Claude API throughput without a higher rate limit, because tokens read from cache don't count toward the default ITPM (input tokens per minute) limit. With an ITPM limit of 2,000,000 and an 80 percent cache hit rate, an organization could process 10,000,000 total input tokens per minute: 2M uncached and 8M cached. The cached tokens are still billed, at the cache read rate. That rate is a fraction of the base input price and differs by model.